**Q: If I disable learning-output-style, that wipes its code off my machine, right? I'd also like to know how to tweak it.**

Disabling does not remove anything. According to the README of Anthropic's learning-output-style plugin, disabling the plugin keeps the code installed on your device, while uninstalling is what removes the code from your device. For changes, the README's third option is updating the plugin, which it describes as creating a local copy of the plugin to personalize it. As a hint, it suggests asking Claude to read https://docs.claude.com/en/docs/claude-code/plugins.md and set it up for you.